Freelance translators working with a localization company report that their Google sign-in to Claude Desktop lapses after a week. Olu, the administrator, suspects a bug.

The company uses in-app Google sign-in to connect Claude Desktop on 3P (the desktop app configured for third-party inference, version 19.28495.1 or later) to Claude Models on Google Cloud (Anthropic managed), the Claude API operated by Anthropic and billed through Google Cloud. This method needs an OAuth consent screen, configured in the project that's set up for the service, with a user type selected under **Audience**:

- **Internal** fits when the project belongs to the same Google organization as the users.
- **External** fits otherwise, and each user is added under **Test users**.

The translators are outside the project's organization, so Olu chose **External**. A test user's sign-in expires after seven days, which explains the reports. Google's Manage App Audience page covers other limits and publishing the app.